**Q: I inherited a script that pulls from the Claude Enterprise Analytics API. It joins on `actor.email` and loops over `summaries`. Will it survive a switch to API version `2026-10-21`?**

Both reads need editing first. On `2026-10-21`, the per-user usage and cost reports put the address in `actor.email_address`, and `actor.email` is gone. Activity summaries arrive under `data`, and `summaries` is gone.

Neither removal produces an error from the API, so the script only sees missing fields. Check which version it sends today: newer Anthropic SDK and `ant` CLI releases default to `2026-10-21`, which means an upgrade makes the switch for you.

These two changes concern the Claude Enterprise Analytics API. The Usage and Cost Analytics API shares the SDK's `.analytics` accessor but is a separate API.